Exhibit notes for a museum audio guide run from two lines to twenty pages. The guide's developer calls Claude Opus 4.6 on Amazon Bedrock (bedrock-runtime) and trims every note to a fixed word count, which cuts some too hard and others too little.

Token counting replaces that rule with a measurement of a message's input tokens taken before the message is sent. On Amazon Bedrock (bedrock-runtime), the route to it is Amazon Bedrock's own `CountTokens` API, so that is the call to add ahead of each narration request.

Coverage on bedrock-runtime stops at four models:

* Claude Opus 4.6
* Claude Opus 4.5
* Claude Sonnet 4.6
* Claude Haiku 4.5

Claude Opus 4.6 is among them, so the audio guide can measure each note and shorten only the ones over its target. Any other Claude model has no token counting on bedrock-runtime.